**Starting over when a resumption token cannot continue a request**

A Claude API beta Messages request can fail to pick up from the `resumption.token` it supplied, in which case the server returns HTTP 400. The documented route forward is a new turn. For that, the caller strips out both the token and the appended blocks, or, when working on a Thread, creates a new Thread. The error code that signals this situation is `resumption_token_unusable`.